For reaching out to customers of a MyChatBot sales agent, Claude has three tools that share a prefix: `immediate_outreach_create`, `immediate_outreach_preview_audience` and `immediate_outreach_update_status`. For setting the agent up and giving it business knowledge, the tools include `build_assistant`, `create_website_widget`, `create_faq_knowledge_base`, `create_products_integration` and `create_product_feed_integration`. Both sets are listed under the MyChatBot connector in the Claude marketplace.